**My agent dies mid-run with "Invalid `signature` in `thinking` block"**

*New to the Claude API. After a few turns on Claude Fable 5.2 I get a 400 about a signature. I never touched any signature. What went wrong?*

Check whether the message reads like this:

```
messages.N.content.M: Invalid `signature` in `thinking` block. The block is bound to a different conversation. Remove the block, or set `thinking.block_binding.prefix_mismatch_behavior` to "drop_block".
```

If so, you failed the preserved-thinking check, also called the history-editing check, which Claude Fable 5.2 applies to every account. The thinking block that you sent back no longer matches the conversation around it: your system prompt, your tool list or an earlier message changed after the model produced that block. Compare those three things between the turn that created the block and the failing request.